**Q: New to this. I start Claude Code in auto mode through our company gateway, and before I've typed anything, `/status` already lists Auto mode server as `Disabled`. Did the gateway break it?**

A `Disabled` value right at startup means Claude Code itself is sending requests without auto mode's server-side checks, so look at the configuration. For the session you're testing, remove this setting from both your settings files and your shell:

```
CLAUDE_CODE_AUTO_MODE_SERVER=0
```

If your gateway accepts beta features, also remove `CLAUDE_CODE_DISABLE_EXPERIMENTAL_BETAS=1`, the variable that stops Claude Code from sending pre-release capabilities. That second removal applies only when the gateway can take beta features. Restart Claude Code and check `/status` again.